**Where features plug in: three patterns in the Claude C# SDK**

Non-beta features of the Claude API reach a `client.Messages.*` request in more than one way. Recognizing the pattern tells a C# developer which part of the Anthropic SDK to write against.

**Pattern one: a resource managed beforehand and referenced by id.** User profiles work this way. The application manages them through `client.UserProfiles`, calling `Create(...)` for a new profile, `Retrieve(id)` for a known one, or `List()` to see them. The returned profile id then goes on the request:

```csharp
new MessageCreateParams
{
    Model = "claude-opus-5-6",
    MaxTokens = 1024,
    UserProfileID = profileId,
    Messages = [ new UserMessageParam { Content = "Hello, Claude" } ],
}
```

Here `profileId` is the application's own variable holding that id.

**Pattern two: a tool object inside a `ToolUnion`.** Tool search follows this shape, with one requirement that is easy to miss. The `Type` property of `ToolSearchToolRegex20251119` has to be assigned by hand:

```csharp
new ToolUnion(new ToolSearchToolRegex20251119 { Type = ToolSearchToolRegex20251119Type.ToolSearchToolRegex20251119 })
```

**Pattern three: a container, a tool, and a download afterward.** Agent Skills need several pieces. A `ContainerParams` object lists the skills through `Skills = [new SkillParams { ... }]`, and the request uses it with the code execution tool `CodeExecutionTool20260521`. Retrieving what the skill produced happens on the Files API side of the client. Call `client.Files.Download(fileId)` first, then call `ReadAsStream()` on the response that comes back.

User profiles, tool search and Agent Skills all use the `MessageCreateParams` from `Anthropic.Models.Messages`, not the class of the same name in `Anthropic.Models.Beta.Messages`.